A Claude API response that stops without any text, even though the prompt asked for one word, may have spent its whole allowance on thinking. Thinking is on by default for many Claude models and draws from the same per-response limit as the answer. Leaving headroom adds no charge by itself, since only generated tokens are paid for; reducing the effort parameter is the usual way to generate fewer. The limit to enlarge is `max_tokens`.